**Code review: prompt methods in a Python MCP client**

A pull request adds prompt support to a Model Context Protocol (MCP) client written in Python. An MCP prompt is requested from the server by name and customized with arguments. The submitted code:

```python
async def list_prompts(self) -> list[types.Prompt]:
    result = await self.session().list_prompts()
    return result

async def get_prompt(self, prompt_name):
    result = await self.session().get_prompt(prompt_name)
    return result
```

**Comment on `list_prompts`.** The annotation promises `list[types.Prompt]`, but the method returns the whole result object. Calling the session's `list_prompts()` is correct. The list itself is in the result's `prompts` field, so that field should be returned.

**First comment on `get_prompt`.** The caller has no way to supply arguments. The arguments that a client provides are passed as keyword arguments to the server's prompt function, which uses them to customize the content. A "format" prompt that expects `doc_id`, for instance, gets that value interpolated into its text. Please add an `args: dict[str, str]` parameter and forward it to the session together with the name.

**Second comment on `get_prompt`.** Return the `messages` field. Those messages form a conversation that can be fed directly into Claude, which is what the calling code needs.

Requested version:

```python
async def list_prompts(self) -> list[types.Prompt]:
    result = await self.session().list_prompts()
    return result.prompts

async def get_prompt(self, prompt_name, args: dict[str, str]):
    result = await self.session().get_prompt(prompt_name, args)
    return result.messages
```